**The use-case-triage skill (privacy-legal plugin)**

`use-case-triage` is a skill in the Privacy Counsel plugin, `privacy-legal`, in Anthropic's GitHub repository anthropics/claude-for-legal. Given a data processing activity, it quickly determines whether that activity needs a privacy impact assessment (PIA), needs a mandatory data protection impact assessment (DPIA) under GDPR, or can proceed. It also surfaces conflicts with the company's privacy policy and routes the user to the right next step. Like every output of the plugin, its result is a draft for attorney review, not a legal conclusion.